**What Claude's pixel coordinates refer to**

Pixel coordinates in a Claude API response, whether they describe a bounding box, a click point or a UI element, are measured on the processed image. That is the uploaded image after any resize, with (0, 0) at the top-left corner. When the upload is within the model's size limits, no resize happens and the numbers apply to the upload unchanged. When it exceeds them, Claude downscales it first, and the coordinates must be converted back before use. The limits are 2576 px and 4784 visual tokens for Claude 4.7 and later models, and 1568 px and 1568 visual tokens for all others.